**The upload worked, but the request that uses it fails**

A property-maintenance app lets tenants attach photos and text logs to repair tickets. The backend wraps every attachment in a `document` block when it calls Claude's Messages API. Photos get a 400 error, and so does one enormous boiler log.

Two separate Files API errors explain this. The first is an invalid file type: the file's type must match the content block that references its `file_id`, and an image file in a `document` block does not. Photos belong in `image` blocks.

The second error means the file exceeds the context window size. A 500 MB plain text file in a `/v1/messages` request is an example; it is within the 500 MB per-file limit but still fails with 400. The developer picks the block by file type and uploads a shorter excerpt of the log.